A project manager at a construction company asks Claude to find last week's site meeting in her calendar, and each attempt fails with `AADSTS53003`. Earlier that day, signing in had unexpectedly jumped to her web browser. Her tenant requires a compliant device.

She is using the local Microsoft 365 connector in Claude Desktop on 3P, with `microsoftAuthBroker` at its default of `auto`. In that mode, if sign-in through the OS identity broker fails with an error that the broker cannot recover from, the connector falls back to the system browser. It stays on the browser flow until Claude Desktop restarts. On tenants that require a compliant device, tool calls then fail with `AADSTS53003`, unless the browser itself carries the device identity.

The remedy has two parts, in order. Her administrator fixes the broker requirement that caused the fallback, and then she restarts the app.